**Code execution is a server tool**

Code execution in the Messages API is a server tool, which means a tool that runs on Anthropic's infrastructure. Two things follow for the developer. First, there is no handler to write for it, since the Python that Claude produces runs in a container on Anthropic's side. Second, the developer's code sends back no `tool_result`. The tool is enabled by adding one entry to the request's `tools` list.